**Q: I assumed the "bound to a different conversation" 400 applies everywhere. Will Message Batches flag edited history on Claude Opus 5.6 the same way?**

No, batches behave differently. For a regular Messages API request on Claude Opus 5.6, the Claude API checks that the system prompt, tools, and messages before each returned thinking block are unchanged, and by default a failure of this prefix check produces that 400 error. A Message Batches item that fails the same check gets no error by default. The API can drop the failing thinking blocks instead. An error-free batch therefore doesn't show that your conversations are append-only. To find edits, run the prefix check test on Claude Opus 5.6.